A ski rental chain's Rust backend reads booking emails with Claude Opus 5.6 (`claude-opus-5-6`). Its JSON schema is generated from the booking form and puts a `minimum` on party size. The request fails with a 400 error, and the developer has begun deleting such limits by hand.

Structured outputs, the Claude API feature that makes a response follow a schema sent in `output_config.format`, rejects unsupported schema features with a 400 error, and `minimum` is a constraint the API does not support. The Claude Rust SDK offers `anthropic::json_schema::transform()` for this case. Run the schema through it before sending, and it moves the unsupported constraints into the field descriptions, so the limit travels as descriptive text instead of a schema keyword.

The schema that is sent also needs `additionalProperties` set to `false` on every object, and keywords outside JSON Schema, such as OpenAPI's `nullable`, should be removed.